**Q: I assumed gross profit starts from total sales before any deductions. Is that how the model-builder plugin's 3-statement-model skill does it?**

No. The skill's formula reference in Anthropic's anthropics/financial-services repository says, marked IMPORTANT, that Gross Profit must be calculated from Net Revenue, not Gross Revenue:

```
Net Revenue - Cost of Revenue = Gross Profit
```

Gross Revenue is total revenue before any deductions. Net Revenue is Gross Revenue minus returns, allowances and discounts, and most financial statements call it "Net Sales" or simply "Revenue". Cost of Revenue means the direct costs attributable to producing the goods or services sold. The reference gives its reason for the rule: Gross Revenue overstates the true top-line performance, so profitability calculations should always start from Net Revenue.